**5% alpha, 80% power, 15% dropout**

A 5% Type I error rate, 80% power and 15% expected dropout are the assumptions that a sample size calculation falls back on when a user of Anthropic's clinical-trial-protocol skill chooses not to customize them. A value provided by the user replaces the matching default. On the command line for `sample_size_calculator.py` in the anthropics/healthcare repository, these appear for continuous and binary endpoints alike as:

```bash
  --alpha [user provided or 0.05] \
  --power [user provided or 0.80] \
  --dropout [user provided or 0.15] \
```